A developer who maintains an MCP server is writing a Terraform report on his team's OAuth credentials and needs to know which authentication options for the token endpoint the report has to handle. The `anthropic_beta_vault_credentials` data source, which lists a vault's credentials in the Anthropic Terraform provider (public beta), puts this under `items.auth.mcp_oauth.refresh.token_endpoint_auth`. The parent, `refresh`, is the refresh token configuration of a credential that supports token refresh, and its `token_endpoint` is the URL used to refresh the access token. `token_endpoint_auth` has three nested, read-only attributes: `client_secret_basic`, `client_secret_post` and `none`. His report needs a case for each of these three names, and `none` is a nested attribute just like the other two.